The thinking-token-count beta provides estimated tokens in thinking block deltas when a response is streamed. The Anthropic Ruby SDK added support for it in version 1.43.0, released on 2026-05-21. The values it supplies are estimates, they appear in streamed thinking block deltas, and the feature was released as a beta.